**`gcloud auth application-default login --no-launch-browser` for Claude Desktop on 3P SSH sessions**

This gcloud command creates the user's Google sign-in on a Linux or macOS host for SSH remote sessions in Claude Desktop on third-party (3P) 20.12914.0 or later:

```bash
gcloud auth application-default login --no-launch-browser
```

The user runs it once per host, in a terminal there. It is needed when the configured credential kind is gcloud sign-in, or an in-app Google sign-in that isn't passed to the host. A configuration that uses a Google credentials file has a different requirement: the host needs a credentials file at the same place below the user's home directory as on the device.